**How to get an exercise routine from Claude saved into Apple Notes**

These steps use the Claude desktop app on a Mac. They end with a routine written straight into Apple Notes, with nothing to download and nothing to copy by hand.

1. **Install the Claude desktop app on a Mac.** The connector for Apple Notes is enabled once the app is installed.

2. **Connect Apple Notes.** Open Settings > Connectors > Browse connectors > Desktop extensions and connect "Read and Write Apple Notes". This step is required, because the extension is what lets Claude save content into the Notes app.

3. **Decide on Web Search.** This step is optional. Turning Web Search on lets Claude browse online for recent information, such as current exercise guidance and physical therapy best practices.

4. **Write the request.** Tell Claude three things: what you are working on, any limitations or goals, and what format would help you follow through. You can also give the note a name. For example:

```text
I've been dealing with knee pain, and my doctor recommended I strengthen
the muscles around it. I'd like to research appropriate exercises and
create a routine I can do on my own.

Save this to my Notes app as "Knee Strengthening Routine" so I can pull
it up on my phone while I'm exercising. Keep it scannable, with clear
headers and quick reference info only.
```

5. **Have it checked before you begin.** Show the routine to your doctor or physical therapist first, particularly if it is for an injury or for pain. Claude's research does not replace medical advice.